Session threads in the beta Bedrock API of the Claude Platform are addressed beneath their session's path. List Session Threads is a `GET` on the `/threads` collection, Get Session Thread is a `GET` that adds `{thread_id}`, and Archive Session Thread is a `POST` that ends in `/archive`.

```
GET  /anthropic/v1/sessions/{session_id}/threads
GET  /anthropic/v1/sessions/{session_id}/threads/{thread_id}
POST /anthropic/v1/sessions/{session_id}/threads/{thread_id}/archive
```